**Q: I'm new to month-end close and just installed Anthropic's finance plugin. How am I supposed to decide which swings in the P&L are big enough to chase down?**

You define what counts as a "material" variance, meaning one that requires investigation. The plugin's financial-statements skill lists four common approaches. A fixed dollar threshold flags variances exceeding a set amount, such as $50K or $100K. A percentage threshold flags variances exceeding a set percentage, such as 10% or 15%. The combined approach flags a variance when either the dollar or the percentage threshold is exceeded, so crossing one of the two is enough. Scaled thresholds differ from one line item to another, based on each item's size and volatility.